Status codes `400`, `403`, `404`, and `413` from `POST /v1/organizations/plugins` (Claude Enterprise Plugins API) each point to a different problem. `400` means the upload breaks the upload requirements, or the marketplace is synchronized from Git or already holds 1,000 plugins. For those marketplace cases, upload to another `manual` marketplace or change the repository instead. `403` means `marketplace_id` is a member's personal marketplace. `404` means it is not a marketplace of the organization, so look the ID up with `GET /v1/organizations/plugin_marketplaces`. `413` means the request body exceeds 200 MB.